**Does responding to a Safety Case leave it open?**

*On Claude Models on Google Cloud (Anthropic managed), I'd like to post a quick first reply to a Safety Case and keep it open while we look further. Does that work, and what permission is involved?*

It doesn't work that way, because responding to a Safety Case closes it. Prepare your full answer before calling this Safety Cases API route:

```
POST /v1/compliance/review/cases/{id}/respond
```

The call needs `complianceReviewCases.update`. Among the predefined IAM roles, that permission appears only in `roles/claude.admin`, so a caller holding just `roles/claude.user` or `roles/claude.viewer` receives HTTP 403. To inspect a case beforehand, use `GET /v1/compliance/review/cases/{id}`, which needs `complianceReviewCases.get`.